**Laptop slept mid-session. After reconnecting to the paused Claude Managed Agents session, where's my to-do list of custom tool calls, and why does one I approved still say `ask`?**

Take the latest `session.status_idle` event and read `stop_reason.event_ids`, which lists the calls waiting for an answer. With async tools, a waiting call might be missing from that latest idle event.

The lingering `ask` is expected: a call keeps showing it after you approve. Search the session's events for the `user.tool_confirmation` you sent, counting it in `events.list()` only if it has a `processed_at`. If it is there, send only the call's `user.custom_tool_result`. Skip any call whose thread has terminated or that already shows a result you didn't send.